To make Claude Opus 5.6 think more or less deeply, a developer adjusts the effort parameter. Left unset on the Claude API, effort takes the value `medium` for this model. Earlier models had a manual `budget_tokens` mode called extended thinking. Claude Opus 5.6 instead chooses its own amount of thinking under the guidance of effort, and this always-on mode is named adaptive thinking.